Soil-sample lookups in a farm-management assistant are slow, and the developer wants Claude to deal with calls that are still in progress. The company's Claude API organization has zero data retention (ZDR), so the question is whether unfinished calls get stored somewhere.

Async tools cover this case: requests to `/v1/messages` that use the wait tool or return tool results with `status: "running"`. They are eligible for Legacy ZDR and Enterprise Frontier Safeguards ZDR (EFS ZDR, in beta), but not for HIPAA readiness.

Storage depends on whether the request uses a message thread (`thread`). Without one, async tools add no storage of their own. A message thread is not ZDR eligible, and its retention applies to the whole conversation, running calls included. To remain within ZDR, the farm assistant uses async tools without `thread`.